**The openpyxl example in xlsx-author**

xlsx-author, a skill in the earnings-reviewer plugin of Anthropic's financial-services repository, shows this `openpyxl` script:

```python
from openpyxl import Workbook
from openpyxl.styles import Font, PatternFill

wb = Workbook()
ws = wb.active; ws.title = "Inputs"
ws["B2"] = "Revenue"; ws["C2"] = 1_250_000_000
ws["C2"].font = Font(color="0000FF")           # blue = hardcoded input
calc = wb.create_sheet("DCF")
calc["C5"] = "=Inputs!C2*(1+Inputs!C3)"        # black = formula
wb.save("./out/model.xlsx")
```

It creates a workbook, renames the active sheet "Inputs", colours the hardcoded revenue figure blue, adds a calculation sheet named "DCF", writes a formula as a string and saves the file to `./out/model.xlsx`.